**Is a sandbox optional for Claude computer use, or a real requirement?**

*Honestly I'd hoped to skip the container step for a weekend prototype and deal with isolation later.*

It's a requirement. The computer use tool needs a sandboxed computing environment, a contained space where Claude can safely interact with applications and the web. Anthropic's reference implementation shows one way to build it: the virtual display, desktop, applications, tool implementations and agent loop all run inside a Docker container, which provides the security and isolation. Containing everything doesn't hide it from you, because the container has port mappings for viewing the environment and interacting with it. For a prototype, you can start from the containerized environment at https://github.com/anthropics/claude-quickstarts/tree/main/computer-use-demo instead of building your own.